While tidying up old settings on Friday, Wen deleted a row for an internal service address. On Monday, Claude's requests to that service return HTTP 403: "request blocked: this credential's audience isn't registered as a gateway for this organization".

In Claude Tag, this reason means the gateway was removed from the **Gateways** table on the **Federated agent access** page while its connection is still in a bundle. Claude can't get a token for an address that isn't registered, so the leftover connection stops working.

Wen has two options. To keep the gateway, she clicks **Connect a gateway** in the **Gateways** section and enters the same address, which restores the existing connection in its bundle. To drop the gateway for good, she deletes the connection from its bundle. Changing federated connections needs an organization Owner, or an admin with full Claude Tag management permission.